**Do I have to fetch the agent before changing its model?**

*I have the agent ID saved in config. Is that plus a model name enough?*

Retrieve it first. In Claude Managed Agents (beta), the update takes the agent's `id` and its current `version`, and the retrieved agent also shows which model settings you have today. With the Python SDK and the retrieved object in `agent`:

```python
updated_agent = client.beta.agents.update(
    agent.id,
    version=agent.version,
    model={
        "id": "claude-opus-5-6",
        "effort": "medium",
        "inference_geo": "us",
    },
)

print(updated_agent.model)
```

Here `effort` is the effort level, and `inference_geo` pins where inference runs. Change or remove them to suit your agent. A move to a new model replaces the whole `model` value, so any setting you omit is reset. If the new model doesn't support a setting, you get a 400 error and the agent stays unchanged.